**Q: Hi all! Our self-hosted Claude Managed Agents setup uses the `gateway` provider with the `vertex-raw-predict` format, all defaults. Quick turns succeed and big write-ups fail. I've spent a day hunting for a buffering option. Wrong track?**

Probably, yes. With the `gateway` provider, the `streaming` setting is off by default for `vertex-raw-predict` (and for `bedrock-invoke`), so your server isn't streaming. Disabling buffering is the remedy for servers that do stream.

On a non-streaming server where only long replies fail, lengthen the read timeouts. Raise them on the model gateway and also on its proxies, so that they match `limits.model_call_timeout`, which is 20 minutes by default. Changing the gateway alone leaves the proxies uncovered, so include both. If your server has a custom `limits.model_call_timeout`, match that value.